**Is there a fill-in-the-blanks prompt for telling Claude who I am and what I'm after?**

Yes. The Claude Academy course AI Fluency for Scientists (beta) uses this pattern for setting goals with Claude:

```
I'm a [your role] and my work focuses on [your research area]. My goal is to accelerate my work using AI. Your goal is to make me a step-by-step plan.
```

It carries four pieces of information: your role, your field, your own goal and Claude's goal. Replace the two bracketed placeholders with your role and research area. The sentence beginning "My goal is" states what you want to achieve, and the one beginning "Your goal is" states what Claude should deliver.